The Zoom plugin for Claude reports, in its Electron Meeting SDK troubleshooting notes, that the crawled API reference marks deprecations in several areas, including webinar modules and some setting-related modules. Two actions follow in the notes. New dependencies on deprecated modules should be avoided, and if legacy support is required, those modules should be isolated behind adapter interfaces.